Two SSE streams in Claude Managed Agents (beta) have paths that end differently. Streaming at the session level uses a path ending in `/events/stream`. Streaming a single thread, meaning the events of one subagent in a multiagent session, uses a path ending in `/threads/{thread_id}/stream`, with no `events` segment. Code that builds both URLs by hand needs a separate pattern for each. In the Python and TypeScript SDKs, the thread stream is opened with `client.beta.sessions.threads.events.stream`, the StreamThreadEvents operation.